**Q: We've built plenty of real-time apps, but this is our first custom Zoom video session on the Mac. How should we model participants and streams so state stays consistent?**

The Video SDK macOS 5-Minute Preflight Runbook in the partner-built Zoom plugin for Claude gives three rules for event and state handling in a Zoom Video SDK app. Participant state should be keyed by user/session IDs. Subscribe and unsubscribe transitions should be reconciled for all three kinds of stream: video, audio and share. Reconnect events and device-change events should be treated as "first-class state transitions", in the runbook's words.

When reviewing your design, confirm that a reconnect or a device change is part of your state model in the same way as any other transition.